`?RequestOptions $options = null` is the optional third parameter of a middleware in the Anthropic PHP SDK. It receives the request's `Anthropic\RequestOptions`, which merges the client's options with the call's options, so you can read one such as `fallbackState`. Treat the object as read-only: every middleware and every retry of the request shares it. Since the SDK fills this parameter on every call, rewrite any callable that uses its third parameter for something else.

```php
use Anthropic\RequestOptions;
use Psr\Http\Message\RequestInterface;
use Psr\Http\Message\ResponseInterface;

$middleware = function (RequestInterface $request, \Closure $next, ?RequestOptions $options = null): ResponseInterface {
    return $next($request);
};
```